Sixty seconds or thirty minutes: how long a self-hosted Claude Managed Agents worker (beta) stays with an idle session depends on how it was started. Thirty minutes applies to workers launched by the `cma-sandboxes` Helm chart, and the value to edit there is `sandbox.idleTimeout`. Sixty seconds is the general default. To override it, give the `ant` CLI worker the `--max-idle` flag, or configure `EnvironmentWorker` with `max_idle` in Python, `maxIdleMs` in TypeScript, or `MaxIdle` in Go.